`managed-agents-2026-04-01` is listed as the required beta header for permission policies in Claude Managed Agents. Beta headers in general open access to experimental features and new model capabilities ahead of their inclusion in the standard API. Permission policies, which are in beta on every model, control whether calls to the agent toolset, MCP toolsets and custom tools can run, using the types `auto`, `always_ask` and `always_allow`.